An empty input list, a loosely defined verdict and an ignored return value are typical defects in agent-written, phased work on Claude Managed Agents (beta). For example, a verification phase may depend on a list of findings that can be empty. The prompts written for its agents may define "confirmed" or "passed" differently than intended. An earlier phase may return a value that nothing downstream reads or checks. All three are found by reading the dynamic workflow, the plan that the agent wrote to start the run.